**Q: I saw something called Lens Studio while browsing plugins for Claude. What is it for?**

Lens Studio is a plugin in the Claude marketplace for augmented reality (AR) development. Its listing calls it an agentic AI system that helps you build, debug, and generate Lenses for Snapchat and Spectacles. You work with it through natural language interactions, describing what you want in ordinary words, and the listing says this brings AR development assistance directly into your workflow. The extension connects to a running Lens Studio session, so version 5.15 or later has to be launched before you install it.